Whether users should see reasoning decides which thinking setting fits a Claude Sonnet 5.6 application. To show reasoning summaries plus the progress updates written between tool calls, which is what Claude Sonnet 4.6, Sonnet 4.5, Sonnet 4 and Haiku 4.5 give by default, set `display: "summarized"` in the Messages API thinking configuration. To show nothing but a summary of each progress update, choose `display: "updates"` and send the beta header `thinking-display-updates-2026-08-18`, which that value requires.